**Sending all running foreground tasks to the background**

With bash commands and agents running in the foreground of a Claude Code session, a user may want all of them backgrounded at once. Version 2.1.0 unified backgrounding for the two kinds of task on January 7, 2026, so that one keypress handled every running foreground task together. The shortcut for it was Ctrl+B.